**What type comes back on the Bedrock thread stream?**

*I figured a thread stream is just messages, so I modeled one message struct. Is that enough for Managed Agents on Amazon Bedrock?*

A single message struct won't cover it. Every server-sent event from Stream Session Thread Events (`GET /anthropic/v1/sessions/{session_id}/threads/{thread_id}/stream`, Managed Agents beta) is a `BetaManagedAgentsStreamBedrockSessionThreadEvents`. That type is a union of 39 event types. Among them are `BetaManagedAgentsBedrockUserMessageEvent`, `BetaManagedAgentsBedrockUserInterruptEvent` and `BetaManagedAgentsBedrockUserToolConfirmationEvent`, with 36 more besides. Messages are only one part of what a thread emits, so your parser has to work out which member of the union each event is before it reads that event's fields.